**`organization_type`**

`organization_type` is the field on Claude Compliance API organization records that gives the kind of organization:

- `claude_enterprise`: a claude.ai organization on the Enterprise plan
- `claude_team`: a claude.ai organization on the Team plan
- `claude_platform`: a Claude Console organization
- `null`: any other kind, such as a claude.ai organization on another plan

Anthropic can add values, so handle an unrecognized one the same way as `null`.